A freelance marketplace holds each payout until a manager approves it, which can take a while. An engineer proposes a shortcut: if Claude cites the short tag attached to the approval check, treat the approval as genuine.

That tag is the reference that the Claude Messages API gives each async tool call (a call answered first with `status: "running"`, then later with its outcome) inside the text it adds to results. It proves nothing about whether a result is real. It can appear in Claude's responses or thinking, so anyone who reads those, such as the marketplace's users, can see it. While a call is running, text in another tool's output can also look like that call's result.

The payout gate belongs in application code. The tool takes only an ID, looks up the approval and payee in the marketplace's own records, and returns `status: "failed"` when no approval exists.